**Daily summaries and weekly reports in the email-agent demo**

Actions that run on a clock, like a daily summary or a weekly report, take two pieces of setup in Anthropic's email-agent demo (claude-agent-sdk-demos repository). One is the cron schedule, which has to be configured in the scheduler, outside the listener file. The other is the listener itself, whose handler gets no email and has this signature:

```typescript
handler(data: { timestamp: Date }, context: ListenerContext)
```

The demo's listener-creator skill calls this a scheduled listener, and its config sets `event: "scheduled_time"`.